**I'll be driving the Verification Portal while our Google Cloud project owner runs the commands. Is there anything I should have decided in advance, or can it all be edited in settings later?**

Settle one answer beforehand. After you grant verification access and before you verify the link, Anthropic's portal can ask what an AWS account or Google Cloud project is used for. **Internal use** means assistants, coding help, or data analysis for you or your team. **Customer use** means a product or service that people outside your business use, even if it's free or end users can't prompt the model.

You can't edit this answer yourself afterward, and a change needs Anthropic support. Some access levels also work only with **Internal use**.